**Decision guide: sourcing the numbers for a monthly Claude leadership report**

A monthly report usually mixes several kinds of data, and Claude Platform serves each kind from a different API.

**"What did we use and spend?"** Call the Usage and Cost Analytics API, which is in beta, at `/v1/organizations/analytics/usage` and `/v1/organizations/analytics/cost`. Both paths work on Claude Platform on AWS and on Claude Models on Google Cloud (Anthropic managed). A Claude Enterprise organization needs a key with the `read:analytics` scope. The older Usage and Cost API is the legacy route; its usage endpoint, `/v1/organizations/usage_report/messages`, is listed for Google Cloud but not for AWS.

**"Are developers adopting Claude Code?"** Use the Claude Code Analytics API, which covers adoption and developer productivity.

**"What limits are we under?"** The Rate Limits API reads organization and workspace limits and can set workspace limits. On Google Cloud, the listed endpoints only read: `GET /v1/organizations/rate_limits` and `GET /v1/organizations/workspaces/{workspace_id}/rate_limits`.

**"What happened in the organization?"** Audit and activity data comes from the Compliance API. A Console Admin API key reaches only part of it.

**"Were there enforcement actions?"** Register an endpoint with organization webhooks, which deliver events about enforcement actions on your organization's user profiles.

**Adjust for where you run.** On Google Cloud, the other callable Admin API areas are workspaces (create, get, list, update, archive), external keys for customer-managed encryption, and telemetry destinations that send OpenTelemetry traces to an observability platform. A Claude Enterprise report can also draw on Enterprise-only endpoints: groups, custom-role reads, Claude Academy enrollments, the Spend Limits API and the Plugins API, plus the beta Claude Tag API, project tag endpoints and Claude Code Managed Settings API. The beta IP allowlist endpoints serve both Enterprise and Claude Console organizations.